A change-approval form at a commercial laundry service has a box labeled "pass criteria", and the developer of its route-planning assistant must fill it in. The change sends an MCP tunnel in Claude Enterprise through an HTTP forward proxy. The first draft read "every diagnostic line says OK".

No run could meet that wording. In the output of the tunnel client's `doctor` command, which shows how the client connects to Anthropic, the `path` lines begin with `SKIP` by design, since testing the connection is the job of the `auth` check.

Accurate criteria look at the two `relay.anthropic.com` hostnames. Each one needs a `path` line that names the forward proxy, plus an `auth` line that begins with `OK`. One good hostname isn't enough. If anything is missing, the operator halts the change, fixes the cause and runs `doctor` again.